A warning is called for when a privileged investigation memo is being drafted for the first time while high-priority sources remain open on the checklist. Revisions carry a separate rule: the changes are to be shown first, and the rewrite follows. Claude receives both instructions from the investigation-memo skill of the `employment-legal` plugin, published in Anthropic's claude-for-legal repository on GitHub.